Profile, cart, memory facts, page and store context change with each request, and the reference agents in anthropics/commerce-agents put them inside the fence, the labeled wrapper also used for third-party content. They arrive in a system message that follows the user's message, and backend context blocks are capped separately. The builder is `build_dynamic_context` in the `prompt.py` of each role. When the model supplies a result count, it cannot exceed `max_search_results`; the clamping is done in `commerce_common/execution.py` by `clamp_limit`.